The disk on a recipe app's agent server keeps filling up. A developer traces the growth to months of conversation logs and tool outputs that his own worker wrote, and he asks when Anthropic will clear them out.

Anthropic will not, because it can't. The app uses Claude Managed Agents (beta) with a self-hosted sandbox, where the worker is the process on the developer's infrastructure that claims work and serves sessions. Session content falls outside Anthropic's data lifecycle controls from the moment it reaches that worker, so Anthropic cannot enforce retention in the developer's environment. It also has no visibility into what the worker does with content after delivery.

Conversation content and tool outputs pass through the worker and stay in the environment. Retaining, redacting or deleting them falls to the developer, who needs his own cleanup of those log files.